Real clicks, sources, positions, spend and conversions are the figures that Claude can read from a user's Google Search Console, Google Analytics and Google Ads, according to one Claude marketplace listing. This access depends on connecting the plugin that the listing describes, which is OpenRush, a plugin for SEO (search engine optimization) and competitor analysis with live search data.